Anthropic's Prompt Engineering Interactive Tutorial is published in the anthropics/courses repository on GitHub, and it also exists in a second form on Google Sheets. That spreadsheet edition uses Anthropic's Claude for Sheets extension. The tutorial's README links to it and says, "We recommend using that version as it is more user friendly."